**`https://api.github.com/user` as a test endpoint for the gateway**

`https://api.github.com/user` serves as the target for an end-to-end check of the self-hosted Claude Managed Agents egress gateway. Take an environment variable credential named `GITHUB_TOKEN` that lists `api.github.com`, create a session with the vault that holds it, and have the agent run:

```bash
curl -sS -H "Authorization: Bearer $GITHUB_TOKEN" https://api.github.com/user
```

The output should be the profile of the GitHub account that owns the token. That result means the gateway replaced the sandbox's placeholder with the token.